**We have two Claude Security webhooks on a moved project: one to Slack, one to our own endpoint. Slack still works, the other went quiet. Any idea why?**

When a project moved to the new Claude Security experience, its webhooks were copied where possible. Slack webhooks need no change, which is why that one kept working. Other webhooks got a new signing secret and now use Standard Webhooks signatures. If your endpoint checks signatures, it refuses the messages until you update it, and refused messages are dropped after a few retries. Update the receiver with the new secret and a Standard Webhooks check soon, because dropped messages stop being retried. Claude Security is an Enterprise beta.